The work stats endpoint, `GET /v1/environments/{environment_id}/work/stats`, returns the queue state of an environment in self-hosted Claude Managed Agents (beta, header `managed-agents-2026-04-01`). Its response has three counts and one timestamp. When nothing is queued and no worker has polled in the last 30 seconds, every count is 0 and the timestamp is `null`:

```json
{
  "type": "work_queue_stats",
  "depth": 0,
  "pending": 0,
  "oldest_queued_at": null,
  "workers_polling": 0
}
```